Whether the settings made in Claude Desktop's Setup survived a new device profile depended on which keys the profile carried, as of v5.11492.0, released on 2026-11-12. They stayed in effect when the profile was limited to SSH and WSL file downloads (`remoteFileDownloads`, beta), client certificate sites (`builtinBrowserClientCertificateHosts`) or the logo (`deploymentLogo`). They were replaced, even on an updated device, once the profile included one of the two remaining keys from that release: `autoModeClassifierModel` or `enforceConsoleSignInOrgList`.